**Q: I've been bidding for years and check every listing site each morning. Surely daily is the safe default for all of them?**

The grant-rfp-writer skill in Anthropic's Small Business plugin recommends three different rhythms in its `opportunity_sources.md` reference. Daily checks are for high-volume commodity feeds like DIBBS, the Defense Logistics Agency bid board, where speed is the entire advantage. Grants and most contracting get a weekly check, because grant cycles are slow and a daily look finds nothing most days. Agency forecasts get a quarterly review. Forecasts are how a small organization gets ahead of a solicitation instead of scrambling after it, and the reference says quarterly is enough to catch them.